**Updating Sorbet and RBS annotations for one-value fields in Ruby**

Type annotations for required single-value fields get simpler in v2 of the Claude Ruby SDK, released for Claude API version `2026-10-21`. Under Sorbet such a field is a `Symbol`, and under RBS it is the literal itself, for example `:text`. To satisfy Sorbet, change `.new(type: "text")` to `.new(type: :text)` or drop the keyword, since a `String` is no longer allowed by the type. Remove references to the aliases that are gone: `type_` on each class in RBS, plus `Type::TaggedSymbol` and `Type::OrSymbol` in Sorbet.